**Q: How will we know that Anthropic has approved our request for Claude Enterprise MCP tunnels? Does something new show up?**

Have an Owner open **Organization settings** in claude.ai. After the organization receives access to MCP tunnels, which link private Model Context Protocol (MCP) servers to claude.ai, a **Tunnels** entry appears there for Owners. "Owner" covers members who hold either the Owner role or the Primary Owner role.

The signal fails in one case. Organizations that took part in the claude.ai research preview have the **Tunnels** page already, so seeing it tells them nothing about access. They still have to ask their Anthropic account team for access before they upgrade.